"Glaze Mixing Guide (Cone 6)" is the label that a pottery studio's owner wants to see on her uploaded instructions for Claude, with capitals, spaces and parentheses intact. A custom Agent Skill on the Claude API, an uploaded folder built around a `SKILL.md` file, carries two names, and her label belongs in the second.

The first is `name` in the YAML frontmatter of `SKILL.md`. It allows at most 64 characters, only lowercase letters, numbers and hyphens, no XML tags, and neither reserved word, `anthropic` or `claude`:

```yaml
name: glaze-mixing-cone-6
```

The second is `display_name`, which is optional, can run to 255 characters and doesn't have to be unique within the workspace. Another Skill there could therefore share the same label. If the upload omits `display_name`, the value is derived from `name`, so the owner's wording has to be set explicitly.